`userPluginMarketplacesEnabled` concerns plugin marketplaces that users add in the Claude tab of Claude Desktop. From v20.12914.0 (2026-12-31), most plugins from those marketplaces also ran in Code sessions on the computer, unless this key is `false` or Claude Code's managed settings list allowed or blocked marketplaces. In the same release, `disableAutoUpdates` set to `true` also kept "Sync automatically" off for those user-added marketplaces, and `disableNonessentialTelemetry` did the same.